The address api.devexpress.com appears in the Claude marketplace listing of a DevExpress plugin as the host that one of its parts connects to. Anyone checking what the Dx Devextreme plugin connects to will find the address beside that part's name. The part that makes this connection, included along with the plugin's DevExtreme skills, is called Dxdocs.